Onboarding a customer to Enterprise Frontier Safeguards (EFS) on Claude Platform is the process in which a platform asks Anthropic to approve that customer's user profile for EFS. The standard flow opens with three steps. The platform first checks that the customer is eligible, then creates and marks the user profile, and then waits for Anthropic's approval. While approval is outstanding, Anthropic can refuse requests for that customer in any workspace that has EFS turned on.